**Using a lower-cost model for the easy parts**

Simple chores such as extracting a date from a page can tempt a developer to flip the agent's model for one request. On the Claude API, the model that receives this request cannot read the prompt cache built by the main model, because each cache is tied to one model; tools, system and messages are all rebuilt. The better arrangement leaves the primary conversation on its one model throughout and hands each chore to a subagent that runs the cheaper Claude model.